**Sending a new config to a running sandbox**

A caller that needs to change the sandbox config after a command has started opens a descriptor, such as the read end of a pipe, and writes one JSON object per line into it. Every line must be a complete config and not a patch: it needs both `network` and `filesystem`, passes the settings file's schema validation, and resets any omitted key to its default. The Anthropic Sandbox Runtime reads these lines when `srt` is started with `--control-fd`.

```bash
srt --control-fd 3 -- npm test
```

A line in the settings-file shape:

```json
{"network": {"allowedDomains": ["example.com"], "deniedDomains": []}, "filesystem": {"denyRead": [], "allowWrite": ["."], "denyWrite": []}}
```